**The beta belongs on ordinary turns too**

Diego runs a travel-planning chat. He fetched a condensed version of a customer's long conversation through a separate call, placed it at the start of the history, and is now reviewing the code that sends the customer's next message. That code passes no betas.

It needs one. With on-demand compaction on the Claude API, a separate request returns a summary that replaces earlier turns. The beta `compact-2026-09-04` is required on that summary request, and it is also required on the conversation's regular requests once the history contains the summary. In the Python SDK, with `shared` holding his model, system prompt and other fixed parameters:

```python
history.append({"role": "user", "content": next_message})
m = client.beta.messages.create(
    **shared, messages=history, betas=["compact-2026-09-04"]
)
```

Diego can simply pass the beta on every turn of a conversation that he plans to compact in the background.